An HR partner who maintains her company's engineering career ladder has always tied a leader's reach to the number of people reporting to them. Lately her most senior engineers without reports direct AI agents, and she wants to understand what that means for the two tracks. The guest lecture "Back to Individual Contributor (IC)", scheduled for December 17, 2026 and listed on Anthropic's claude.com site, takes up this question. According to its listing, the session covers how AI agents let a senior individual contributor (IC) "scale their judgment through agents instead of headcount" and how that changes the dynamic between ICs and managers. The speaker is Ryan Law, Senior Principal Software Engineer at Grab, and the listing notes that his views don't represent Anthropic.